`--no-owner` and `--exit-on-error` are the `pg_restore` flags in the Kubernetes load command for a self-hosted Claude Managed Agents backup:

```bash
age -d -i cma-backup.agekey cma_server-<old-version>.dump.age \
  | PGSSLMODE=require pg_restore -d '<connection-string-for-restored-database>' --no-owner --exit-on-error
```

Substitute the paths of your backup key and backup, and a connection string for `<database>_restored`. The `pg_restore` must have the same major version as your database server. On an error, fix its cause, run `DROP DATABASE <database>_restored;`, create that database again, and repeat the load.